**Can I copy the sample app for my own project?**

A freelance developer, Marco, needs to build a customer support agent quickly. He finds a working router with specialist agents inside Anthropic's single-agent-loop-kit repository and considers pasting it into his project.

He should not. In the kit's `examples/support-desk` example, the `app/` directory is the "before" system, the state the support desk is in when the exercise begins. It consists of a router plus six subagents, and each subagent has its own prompt, its own tools and its own context. Its gaps were left in on purpose so that someone practicing with the kit has something to audit. The example's README says it directly: "do not copy it as a starting point." Marco can use `app/` to rehearse an audit, but copying it would carry those deliberate gaps into his own code.